**Choosing where to save a Claude Code output style**

Who needs an output style determines where its markdown file belongs. (An output style is a saved instruction set that adjusts Claude's role, tone, and format.) If teammates should receive it along with the code, make it a project-level style by committing it under `.claude/output-styles/` in the repository. If you want it on hand in any project you open, make it a user-level style by saving it under `~/.claude/output-styles/`.